**Model IDs that write progress updates as `thinking` blocks**

Progress updates, a Claude API beta, are the brief notes Claude writes between tool calls. Nine models deliver them in `thinking` blocks:

| Model | ID |
|---|---|
| Claude Fable 5.2 | `claude-fable-5-2` |
| Claude Mythos 5.2 | `claude-mythos-5-2` |
| Claude Fable 5.1 | `claude-fable-5-1` |
| Claude Mythos 5.1 | `claude-mythos-5-1` |
| Claude Fable 5 | `claude-fable-5` |
| Claude Opus 5.6 | `claude-opus-5-6` |
| Claude Opus 5.5 | `claude-opus-5-5` |
| Claude Sonnet 5.6 | `claude-sonnet-5-6` |
| Claude Sonnet 5.5 | `claude-sonnet-5-5` |

Any model outside this table puts such notes in `text` blocks.